The Community Moderator role in the Model Context Protocol (MCP) project carries four privileges under SEP-2148, the MCP Contributor Ladder created on 2026-01-15 (status Final). Moderators receive moderation rights on community platforms, namely Discord and GitHub Discussions. They have access to moderation tools and private moderation channels. They hold authority to issue warnings, mute users, or temporarily ban users for Code of Conduct violations. Finally, they are listed in the community moderator roster.